**`user_id` on group members and where it matches**

`user_id` on a Claude Compliance API group member record is the same `user_...` identifier that the Activity Feed, the chat list and the remote session list accept. It also equals `user.id` on local session objects and on user-owned remote session objects. Agent-owned remote sessions are the exception: they carry a human's ID in `started_by_user.id` instead, when one is recorded.